**Q: How do I translate Python's `betas=["feature1", "feature2"]` into Go? And is there a cheat sheet for the other Claude SDKs?**

Go uses a typed slice in the `Betas` field. Every Claude SDK follows the same idea for enabling several beta (experimental) features on one request: list each name, and the SDK sends the `anthropic-beta` header.

| Language | Two betas |
| --- | --- |
| Go | `Betas: []anthropic.AnthropicBeta{"feature1", "feature2"}` |
| C# | `Betas = ["feature1", "feature2"]` |
| Java | `.addBeta("feature1").addBeta("feature2")` |
| Rust | `.betas(["feature1", "feature2"])` |
| PHP | `betas: ['feature1', 'feature2']` |
| TypeScript, Ruby | `betas: ["feature1", "feature2"]` |
| Python | `betas=["feature1", "feature2"]` |

Java is the one that chains a call per name. Replace the placeholders `feature1` and `feature2` with the exact beta names from each feature's documentation.